A language-tutoring product runs its Claude agent in a sandbox hosted on its own servers. The developer wants the tutor to keep notes about each learner's weak verbs. His stopgap is a nightly job that copies a notes folder around, and it sometimes brings back notes that were removed on purpose.

Claude Managed Agents covers memory stores in self-hosted sandboxes, the customer-hosted kind configured with `config:{type:self_hosted}`. Three names are involved. One is `ANTHROPIC_WORK_SECRET`, and the other two are the settings `memory_sync_interval` and `memory_sync_deletions`.

Before extending the copy job, he should look up those three names at `https://platform.claude.com/docs/en/managed-agents/self-hosted-sandboxes.md` and check them against his needs for sync timing and removed notes. The shape, scoping and lifecycle of the memory resource itself are explained separately at `https://platform.claude.com/docs/en/managed-agents/memory.md`.